Before deploying a website that adapts to each visitor, a brand's team can test it on synthetic customers whose histories, goals and circumstances differ. Watching the responses lets the team adjust its objectives and policies first, and once the experience is live it is measured against those same objectives and policies. No one has to script every possible customer journey. Justin Wexler, Netomi's President, said teams using Netomi's Agentic Digital Experience (ADX) do this in the Experience Simulator.